`append_messages()`, `pushMessages()` and `setMessagesParams()` are the calls that tell the Claude SDK tool runner (beta) you are handling conversation history yourself. The first belongs to the Python SDK, and the other two belong to the TypeScript SDK. Calling one inside the loop stops the runner's automatic append for that iteration. TypeScript also offers `runner.params` for reading the request parameters currently in effect:

```typescript
const current = runner.params.max_tokens;
```